**Q: My deploy task needs to know it's targeting staging and which API URL to use. How can I hand values like that to Claude Code when I run the base action?**

Give them as custom environment variables through the `settings` input of the Claude Code Base Action. The input accepts Claude Code settings as JSON, and the variables go in an `"env"` object as name and value pairs:

```yaml
- name: Run Claude Code with custom environment variables
  uses: anthropics/claude-code-base-action@beta
  with:
    prompt: "Deploy to staging environment"
    settings: |
      {
        "env": {
          "ENVIRONMENT": "staging",
          "API_URL": "https://api-staging.example.com",
          "DEBUG": "true"
        }
      }
    claude_args: '--allowedTools "Bash(git:*),Read,Glob,Grep"'
    anthropic_api_key: ${{ secrets.ANTHROPIC_API_KEY }}
```

Each value in this example is written as a string, including `"true"` for `DEBUG`.